Because an absolute number is useless without context, a metrics review should always set its figures against the previous period, the target or a benchmark. The review should also open on its single most important point, the "so what". Claude receives both instructions from the tips in the metrics-review skill, one of the skills in Anthropic's product-management plugin.